# Decision guide: who should get a skill in a Claude organization?

Owners of Claude Team and Enterprise organizations face three distribution choices when they manage skills: the audience, the default status, and how much review user-published skills receive.

**Is the skill relevant to only one team?**
If so, avoid provisioning it to everyone. On Enterprise plans, bundle the skill into a plugin and assign the plugin to that team's group. Members of the group see the skill, and people outside the group don't. A skill added directly through **Organization settings > Plugins & skills** goes to the whole organization, which suits skills with a wide audience.

**Will most users benefit from it?**
Default status describes whether a skill starts out on or off for a user. A skill that is broadly useful to most people is a good candidate for being enabled by default. A specialized skill is better kept disabled by default for the users who have no need for it. Owner-provisioned skills are enabled by default for everyone, and each user can toggle individual skills off, so this choice deserves deliberate attention.

**Should an owner check what users publish?**
The Publishing setting governs skills and plugins that users publish to the organization library.

| Publishing value | What happens to a published skill or plugin |
| --- | --- |
| "Requires review" | An owner must approve it before it reaches everyone. |
| "Open" | It goes straight to the organization library without review and is available to everyone in the organization. |

Pick "Requires review" when an owner should inspect each item first.